HTTP traffic on port 80 to `ports.ubuntu.com`, `security.ubuntu.com`, or `archive.ubuntu.com` is expected from versions older than Claude Desktop 19.9903.0; from that version on, the same update checks go over HTTPS, port 443. Requests for the Node.js package list to `deb.nodesource.com`, made over HTTPS on port 443, are expected from versions older than Claude Desktop 19.28495.1. Both kinds of request come from the virtual machine that runs tasks' shell commands in Claude Desktop on third-party (3P).